**Where's the one place to listen for everything my subagents need from me? Managed Agents, multiagent session.**

Listen on the primary thread, meaning the session-level stream at `/v1/sessions/{session_id}/events/stream`. In Claude Managed Agents (beta), a subagent event that needs your client is cross-posted there. That covers requests for permission to run a tool and custom tool calls waiting for a result. Each cross-posted event has a `session_thread_id` that names the session thread it came from.

Reply with `user.tool_confirmation` for a permission request or `user.custom_tool_result` for a custom tool, and the server delivers it to the correct thread automatically. One thing won't show up on that stream: a call the server denies under the `auto` policy appears only on the subagent's own thread stream.